Companies whose customers apply straight to Anthropic for zero data retention (ZDR) don't receive the ZDR eligibility list, so a failed attempt to list its versions on the Claude API is normal for them. Any other company should verify that the Platform Zero Data Retention terms were accepted and that its credential comes from the organization that serves those customers, allowing a few minutes for access. A failure that persists goes to the Anthropic account team, as does an empty `data` list. The failure in question is a 404 on the version-listing request, part of the `platform-efs-attestation-2026-11-05` beta.